"It never gets my style," a freelance copywriter tells a colleague after another round of AI drafts. Asked what his style is, he shrugs and says he knows it when he sees it.

The Claude Academy course "AI Fluency for Creative Work" names both halves of his difficulty in its Description and Discernment lesson: AI cannot serve a practice you have not described, and you cannot evaluate output against standards you have not made explicit. The copywriter has given the AI no description to serve, and he has given himself no stated criteria for judging what comes back. The lesson's remedy runs in order. He puts his practice into words across what he makes, how he makes it, and how he works, and then converts those descriptions into explicit standards to evaluate work against.